**Where in the Zoom Marketplace do I turn on webhook events for my app?**

Look under **Feature** → **Event Subscriptions**. The webhooks reference of the partner-built Zoom plugin, in Anthropic's knowledge-work-plugins repository, gives five steps for the Marketplace portal:

1. Go to your app in the Marketplace at marketplace.zoom.us.
2. Navigate to **Feature** → **Event Subscriptions**.
3. Add a subscription name and an endpoint URL.
4. Select the events to subscribe to.
5. Save and activate.

The endpoint URL is the address where Zoom delivers its real-time notifications. The plugin recommends this portal route for setup and offers the Webhook Subscriptions API as the alternative for programmatic management.